**How `sra_geo_fetch.py download` handles existing files**

`sra_geo_fetch.py download`, which retrieves a GEO study's FASTQ sequencing files in the nextflow-development skill of Anthropic's bio-research plugin, automatically skips files that already exist. Because of this behavior, an interrupted download is resumed by re-running the same command. If the command below stops partway through study GSE110004, running it again skips the files already present.

```bash
python scripts/sra_geo_fetch.py download GSE110004 -o ./fastq \
    --subset "RNA-Seq:PAIRED" --parallel 6
```